**Our team ships the same Claude agent in four languages. Is there one way to veto a tool call from the SDK tool runner's loop that works in all of them?**

Not from the loop. The tool runner (beta) yields each assistant message before the tools run, and some SDKs allow a *take-over*: you inspect the pending call, then send the assistant message and a `tool_result` for every call yourself. That stops the function in Java and Ruby, and in TypeScript and PHP provided every call gets a result. In Python and C# the function still runs after a take-over, and Go has none. If you use take-overs, limit the number of turns.

The portable option is a check inside the tool's function that returns a "user declined" result. For human approval, a manual loop is the recommended design.